Still saved from weeks ago is the token a survey-analysis company used when it applied to offer customer-controlled storage on Amazon Bedrock. A developer connecting the first client's project to that client's record at Anthropic reaches for it again.

That token will not do. In Enterprise Frontier Safeguards (EFS), linking a Bedrock project to a user profile (the record identifying the end customer to Anthropic) needs a new application token for that project. The AWS CLI issues one:

```bash
aws bedrock start-trusted-access-program-project-application \
  --program-identifier anthropic-efs \
  --project-identifier "$PROJECT_ID" \
  --region us-east-1
```

`PROJECT_ID` is the ID returned when the project was created. The program identifier is `anthropic-efs`, whereas the account application used `anthropic-efs-platform`. The `applicationToken` in the response lasts about an hour, so the developer stores it in `APPLICATION_TOKEN` and sends the link request within that time.